**Adding a Smart Link, database or folder to Confluence Cloud**

To place a Smart Link, also called an embed, in the Confluence Cloud content tree, send `spaceId`, `title`, `parentId` and `embedUrl` to `POST /api/v2/embeds`. A new Confluence database takes the same fields minus `embedUrl` and goes to `POST /api/v2/databases`. For a folder, the call is `POST /api/v2/folders`. Retrieving or removing an existing database or folder uses `GET` or `DELETE` on `/api/v2/databases/{id}` or `/api/v2/folders/{id}`. These v2 calls are documented in the confluence plugin's API reference in Anthropic's claude-tag-plugins repository.